Five minutes before a follow-up call, a sales consultant wants to type a quick question about what a customer said last month and start reading the answer while it is still being written.

Minutes Conversation Memory, the local recording and transcription plugin in the Claude marketplace, includes a native chat panel for recall. The panel recalls policy-authorized meetings, the ones the plugin's access policy permits it to use. It has token streaming, so the reply appears piece by piece as it is generated. Its search is read-only and policy-bound: searching does not alter the meeting files, and it stays within the policy.

The consultant can ask her question in the panel, and it can recall last month's meeting provided that meeting is policy-authorized.